# When the Claude Code `WorktreeRemove` hook runs

A worktree is an isolated working copy for a Claude Code session, and a hook is a handler that Claude Code runs automatically at a lifecycle event. Ordinary git worktrees need no cleanup hook, because Claude Code removes them with `git worktree remove`. Once a `WorktreeCreate` hook builds the working copy, a matching `WorktreeRemove` hook is how you control teardown. The `WorktreeRemove` event concerns worktrees that your `WorktreeCreate` hook produced.

**Interactive and background sessions.** Four situations trigger the event:

- You leave a worktree session and choose removal when Claude Code prompts you.
- You leave a worktree session that you never named, Claude Code finds no changed or untracked files, and it removes the worktree without asking.
- You tell Claude to exit and remove the worktree, and it does so with the `ExitWorktree` tool.
- You delete a background session that runs in the worktree.

**Remote control.** The `claude remote-control` command in `worktree` mode starts sessions in their own worktrees. The hook runs when such a session ends without crashing, or when `claude remote-control` shuts down while some of those sessions are still running. Both cases require that Claude Code finds no changed files, no untracked files and no new commits in the worktree. No prompt appears before the hook runs.

**Subagents and workflow agents.** Their completion is not a trigger. When a subagent or a workflow agent finishes, the worktree that your `WorktreeCreate` hook made for it is kept, and `WorktreeRemove` is not called. Deleting those directories after the work is done is your job.